**I assumed the accessibility skill in Instagram Posts Skills - Automations.app just checks alt text. Is that all it looks at?**

Alt text is only one of its checks. The `instagram-feed-accessibility` skill reviews static Instagram images and carousels, and the plugin's listing names six areas: visual accessibility, faithful alt text, readable typography, contrast, caption support and mobile cropping. So in addition to whether the alt text (the written description of an image) faithfully reflects the picture, the review considers whether the type can be read, whether contrast is adequate and how the image gets cropped on a phone.